Hoping to get her own publishing command back, a technical writer named Ines added `"ship": "off"` under `skillOverrides` in her Claude Code settings. She assumed it would silence the built-in `/ship`, the command that opens pull requests. After a restart, her own `/ship` still wasn't available.

An entry like `"ship": "off"` turns off her own command. In settings, Claude Code's built-in `/ship` goes by the name `ship-local`. So the first step, before turning off the built-in `/ship` or `/steward` to keep a custom command of the same name, is to remove any `skillOverrides` entry that turns off your own command.

Once Ines deletes that line, she can set `"ship-local": "off"` under `skillOverrides` (Claude Code v2.1.333 or later) and restart Claude Code.